**Covered Models retention in the Claude Science desktop app**

Covered Models is a designation Anthropic gives to certain models. When the Claude Science desktop app sends a request to a model with that designation, Anthropic retains the request for 30 days to support its safety work. Feedback submissions are kept under feedback terms of their own. The standalone desktop app closed on December 16, 2026 (January 8, 2027 for Enterprise), with Claude Science now part of Claude.